A bookkeeper who maintains her own website is filling in two fields for every page: the name shown in the browser tab and the short summary meant for search results. She has been pasting identical text everywhere and doesn't know how long either should be.

Those fields are the title tag and the meta description, and both have pass conditions in the audit checklist of the seo-ai-visibility skill, part of Anthropic's Small Business plugin. The checks apply per page.

A title tag passes when it is present, unique, under about 60 characters and says what the page is. A meta description passes when it is present, unique, under about 155 characters and reads like a person wrote it. Both lengths are approximate. Because each field must be unique, her repeated text fails, and each page needs its own title and description.